# Interrupted or Failed Runs: A Decision Guide

The clinical-trial-protocol-skill in Anthropic's anthropics/life-sciences repository drafts clinical trial protocols for devices or drugs and keeps its progress in the `waypoints/` directory. The questions below cover what to do when a run doesn't finish in one sitting.

**Was the session interrupted?** Restart the skill. It resumes automatically from the last completed step.

**Is there earlier work to pick up?** Look at the welcome message. When `waypoints/intervention_metadata.json` exists at startup, the message includes this block, which names the intervention, its type, the finished steps and the step that comes next:

```
✓ Found existing protocol in progress: [Intervention Name]
  Type: [Device/Drug]
  Completed: [List of completed steps]
  Next: [Next step to execute]
```

**Did a step fail during Research Only mode?** The skill instructs Claude to offer a choice between retrying and exiting. It also instructs Claude to save the current state so that the work can be resumed.

**Will finished research be repeated?** The Research Only workflow consists of only two steps. Step 0 uses `references/00-initialize-intervention.md` to collect intervention information, and Step 1 uses `references/01-research-protocols.md` for clinical research and FDA guidance. A step that the metadata marks as complete is to be skipped with the message "✓ Step [X] already complete".

**When are the step instructions loaded?** Each of those files, called a subskill, is loaded on demand. The skill tells Claude to read it at the moment its step is ready to execute and not before.